**Bringing SDK `managedSettings` into the policy merge**

Whether the parent tier of settings, meaning SDK `managedSettings`, takes part in Claude Code's policy merge is something administrators opt into. Claude Code 2.1.133 (May 7, 2026) gave them that control as a key in the admin tier, with the permitted values `'first-wins'` and `'merge'`. The key's name is `parentSettingsBehavior`.